Priya leads a four-person team that builds a booking app, and pull requests pile up faster than anyone can read them. She wants a first pass done automatically so that her colleagues spend their time on the harder questions.

The Code Review plugin, listed in the Claude marketplace on claude.com, is built for this job. It automates code review for pull requests. The work is split among multiple specialized agents that run in parallel, each looking at the same changes from its own angle. Every finding they produce gets a confidence score, and that score decides whether the finding is posted as a comment. To try it, Priya installs the plugin, switches to the branch of a pull request, and runs `/code-review`.